**The scheduled events tag of the Zoom Scheduler API**

The scheduled events tag contains five operations in the Zoom Scheduler API, according to the Scheduler reference of the partner-built Zoom plugin for Claude. They are shown here with their operation IDs:

```
GET    /scheduler/events                                  list_scheduled_events
GET    /scheduler/events/{eventId}                        get_scheduled_events
PATCH  /scheduler/events/{eventId}                        patch_scheduled_events
DELETE /scheduler/events/{eventId}                        delete_scheduled_events
GET    /scheduler/events/{eventId}/attendees/{attendeeId} get_scheduled_event_attendee
```

The plugin's inventory includes no POST operation under this tag.